Half the rows in Mateo's restaurant-feedback spreadsheet are blank. His script sends customer comments to Claude expecting mood scores, yet some replies are friendly chat and others do arithmetic. The cause is the Claude API's default `tool_choice` of `auto`, which lets Claude decide whether to call a tool at all.

The Claude Cookbook shows the same pattern on `claude-haiku-5-5` with a deliberately weak prompt. Under `auto`, a tweet about a great meal got a conversational reply, and a tweet about adopting cats triggered `calculator`. After the sentiment tool was forced, Claude Haiku 5.5 called it every time.

When one tool is needed on every request, Mateo should force it in his Python call:

```python
tool_choice={"type": "tool", "name": "print_sentiment_scores"}
```

This works on Claude Haiku 5.5. Claude Opus 5.5, Claude Sonnet 5.5 and Claude Fable 5.1 reject it with a 400.